A ticket assigned to a junior Rust developer asks him to replace a raw request that generates a link tied to one user profile on Anthropic's API. He scrolls through the methods of `client.user_profiles()` and finds only `create`, `retrieve`, `update`, `list` and `delete`.

What he needs is nested one level down. The Anthropic Rust SDK (`anthropic-sdk-rust`) puts action URLs under `client.user_profiles().action_urls()`. Its one method, `create(ActionUrlCreateParams)`, calls `POST /v1/user_profiles/{user_profile_id}/action_urls`, and awaiting it returns a `UserProfileActionUrl`.

```rust
// params is an ActionUrlCreateParams
client.user_profiles().action_urls().create(params).await
```

He should not confuse it with `client.user_profiles().create(UserProfileCreateParams)`, which calls `POST /v1/user_profiles` and returns a `UserProfile`.